An accountant sat down with a laptop, a small device and a cable, unsure which to touch first. For the Code w/ Claude 2026 Makers Station, the order for getting the ready-made projects onto an M5Stack Cardputer is four steps:

1. Download the project files from the GitHub repo.
2. Plug the Cardputer into the laptop with the USB-C cable.
3. Open Claude Code and point it to the downloaded folder.
4. Follow the on-screen prompts to flash the projects onto the Cardputer.

Flashing means writing the programs onto the device. The downloaded folder that Claude Code is pointed to holds the pre-made projects, their dependencies and the Claude Code skill. The repo's README has fuller step-by-step details if a step is unclear.